After a previous software supplier went quiet once the contract was signed, an agency founder cares as much about help during and after rollout as about features. She wants to know whether that has ever tipped an AI purchase. For TRY, Norway's largest communications group, it set the chosen product apart. According to Anthropic's case study on TRY's adoption of Claude Enterprise, what distinguished Claude from competitors was Anthropic's collaborative approach to implementation and ongoing support. The case study says this offered strategic partnership potential that aligned with two traits of TRY: its entrepreneurial culture and its focus on quality over quantity. TRY had also weighed output quality and reliability, enterprise-grade security and adaptability across departments when it evaluated several AI solutions.